An events agency gave each of its connected tools a separate monthly allowance and is tired of tending them. It asks the developer of its attendee FAQ bot how to put the bot on one standard amount.

Linked billing, the beta Claude Platform feature that bills an app's usage to the customer's Claude organization, offers a default cap, which applies in full to each linked app without a cap of its own. A member with the Admin or Billing role works on the Linked platforms page of the Claude Console. Under **Default spend cap**, they click **Set default** or **Edit**. Next they click the bot, **Edit spend cap**, and **Remove cap**.

The bot then uses the default cap. If the agency has no default, removing the bot's own cap leaves it with no cap.